Two responses cover every verified delivery in the Python handler pattern that wakes a self-hosted Claude Managed Agents worker. `{"status": "accepted"}` goes back when a session run has started and the queue-draining coroutine `drain()` has been scheduled in the background; keep a reference to that task if the framework may garbage-collect it. `{"status": "ignored"}` goes back for every other event type. The event that drives this choice is produced by `client.beta.webhooks.unwrap`.

```python
event = client.beta.webhooks.unwrap(raw.decode(), headers=headers)
if event.data.type != "session.status_run_started":
    return {"status": "ignored"}
asyncio.create_task(drain())
return {"status": "accepted"}
```